A logistics company runs its internal shipment-tracking MCP server behind one Claude Enterprise MCP tunnel, served from two Kubernetes clusters so that calls keep working when one cluster stops. To save time, the platform engineer planned to paste the same credential into both clusters. Now one cluster is due for retirement next quarter, and she wonders how to cut it off without dropping the other.

Each cluster has its own install of the tunnel stack, and the best practice is to give each install its own connect token. Revoking one install's token then keeps the other installs connected. At retirement, an Owner finds the departing install's token by name on the tunnel's page and revokes it. With a shared connect token, she would have to keep that token during the removal and finish by replacing it on the remaining install.